The `clear-addin-cache` scripts in the claude-for-msft-365-install plugin, which clear a sideloaded Office add-in manifest, dry-run by default. Run with no arguments, they list every registered add-in. Given `--id <GUID>` on macOS or `-Id <GUID>` on Windows, they do a dry run, and nothing is removed without `--apply` or `-Apply`. Passing the ID is preferred; a manifest path is an optional convenience that just reads the `<Id>`.

```bash
# list everything, do nothing:
./scripts/clear-addin-cache.sh

# dry-run by ID (preferred), or via the manifest:
./scripts/clear-addin-cache.sh --id <GUID>
./scripts/clear-addin-cache.sh ~/path/to/manifest.xml

# actually remove:
./scripts/clear-addin-cache.sh --id <GUID> --apply
```